**What's a "ramp limit," and is it just another name for a rate limit?**

*Heard it in a planning meeting about Claude Models on Google Cloud (Anthropic managed) and was too embarrassed to ask.*

They're separate controls, and both apply to your token usage on this offering. Rate limits are the ones shown on the **Rate limits** page of the Claude Console, and Anthropic manages them even though Google Cloud handles access and billing. Ramp limits deal with growth: they cap how quickly your Anthropic organization's token usage on a model can increase.

In practice, a capacity plan has two questions to answer for each model. One is whether peak traffic fits within the rate limits, and the other is how fast usage climbs toward that peak.